An operations director wants yesterday's figures waiting at dawn, but worries that a job running with nobody watching might stall on a question or leave duplicate pages.

In the Claude for Manufacturing plugin, Chain 3 runs the `daily-production-report` skill overnight so that the page exists before anyone asks for it. The run is built to be safe unattended. It asks nothing and reports its own gaps. It is also idempotent, meaning a re-run rewrites the same report for that production day rather than producing a second one.

The scheduling trigger belongs to the host, not the plugin, as covered in `../../shared/scheduling.md`. For that reason the skill tells Claude never to tell a user that the report has been scheduled. The director has to look to the host for the trigger itself.